**One server behind the LSEG Financial Analytics Plugin**

The LSEG Financial Analytics Plugin is a partner-built plugin in Anthropic's anthropics/financial-services repository on GitHub. Its data and calculations come from the LFA MCP Server, an MCP (Model Context Protocol) server that provides financial analytics tools from LSEG, the London Stock Exchange Group. Every tool the plugin uses is served by this single server, which means that no additional connectors are needed.

The plugin's commands name each tool exactly as the server exposes it, for instance `bond_price` or `interest_rate_curve`. To keep the tool set readable, the plugin also sorts the tools into 11 categories, each with a placeholder: `~~bond-pricing`, `~~fx-pricing`, `~~ir-curves`, `~~credit-curves`, `~~fx-curves`, `~~options`, `~~swaps`, `~~volatility`, `~~qa`, `~~time-series` and `~~yieldbook`.

The Bond Pricing category, `~~bond-pricing`, holds two tools. The first, `bond_price`, takes a bond identified by ISIN, RIC, CUSIP or AssetId and calculates its pricing, valuation and analytics. It reports yield, duration, convexity, accrued interest and DV01 (the change in value for a one-basis-point move in rates). An analyst can override the price or the yield to run a what-if scenario.

The second tool, `bond_future_price`, applies to bond futures. It returns the contract's fair value and contract DV01, the delivery basket (the bonds that can be delivered against the contract) and the conversion factors, and it identifies the cheapest-to-deliver bond.